A real estate startup has an agent that cleans scraped property listings into a CSV file. The team's quality bar reads "data looks good," and the agent keeps revising with no clear direction.

The fix lies in how the rubric is written. In Claude Managed Agents (beta), an outcome states what "done" looks like, and a separate grader scores every iteration against a Markdown rubric sent in the `user.define_outcome` event. That grader scores each criterion independently, so a vague line gives it nothing firm to check, and the revision loop turns noisy.

Replace impressions with explicit, gradeable statements. "CSV has a numeric `price` column" can be judged met or unmet by inspecting the file. "Data looks good" cannot. The startup should rewrite each line of its rubric until it names one observable property of the listings file.